# Design note: unmapped users under tier mappings and role mappings

Claude for Government lets an organization owner map a directory group to a seat tier and to a role. The two answer different questions. The seat tier is a named level of access that determines the Claude models and usage limits a user gets. The role controls whether the user can access the organization admin portal. They also differ in how they treat members who are in no mapped group, which matters when planning a rollout.

**Roles switch over all at once.** An organization with no group-to-role mapping leaves roles alone, and members keep theirs unless a rule moves them to another organization. The first role mapping changes that for everyone linked to the directory. From then on each such member receives the mapped role, and anyone with no mapped group becomes **User**. A Primary Owner is exempt. Because **User** is the fallback, no group needs to be mapped to it.

**For tiers, check the seat limit.** Mapping a group to a tier that has a seat limit can displace people who aren't in that group. During a reconciliation, the pass that applies directory data to the user list, provisioned users on the tier who belong to no mapped group can be moved to another tier that comes before theirs. If the tier is the one marked **New members start here**, they remain on it.

**What to check beforehand.** Ahead of a first role mapping, list the directory-linked members with portal access who would fall back to **User**. Ahead of mapping a group to a seat-limited tier, list the provisioned users on that tier who are in no mapped group.